An accountant, Wen, receives prep documents from many small clients and dislikes guessing which currency a bare number is in, or where a cutoff figure came from.

The tax-season-organizer skill in Anthropic's Small Business plugin, which prepares tax-season materials for accountants, has a rule for each concern. It tells Claude to state every amount in the output in the business's currency code. Its own sample output shows the style: "Estimated Q2 payment due June 16: USD X — see full breakdown below".

The second rule concerns the USD 600 line, the payment level at which a contractor goes on the candidate list for a 1099-NEC form. That threshold is US law, and the skill tells Claude to name it as such. In a document that follows these rules, Wen sees a currency code on each amount and the threshold's origin stated.